**Q: How would a Claude Code slash command look at two files at once, or at files whose paths never change?**

Both cases use the `@` prefix, which includes a file's contents in the command's prompt. One prompt can hold several such references. The command-development skill in Anthropic's plugin-dev plugin shows a comparison that goes on to ask for breaking changes, new features and bug fixes:

```markdown
Compare @src/old-version.js with @src/new-version.js
```

Files you already know can be referenced statically, with no arguments needed when the command is invoked:

```markdown
Review @package.json and @tsconfig.json for consistency
```

That second example then asks Claude to ensure the TypeScript version matches, dependencies are aligned and the build configuration is correct.